**I was planning to organize my Claude API uploads by sending names like `reports/q1/document.pdf`. The folder path gets saved as part of the name, right? And what if my code sends no name at all?**

The folders won't survive. When you upload through `POST /v1/files`, the Claude API looks at the `filename` on the multipart form part and keeps only its final path component. A part named `reports/q1/document.pdf` is therefore stored as `document.pdf`.

If the `filename` is missing or empty, the API substitutes one. It uses `unnamed` and appends the extension that matches the file's stored `mime_type` (its media type, such as `application/pdf`), provided that extension is known. Because directory information is dropped, anything you want to see in the stored name has to be in the last component itself.